To find out when an agent session's history was shrunk to stay inside the model's context window, watch the session's events. Claude Managed Agents does this shrinking, called compaction (in beta), on its own at all times, so nothing has to be switched on. Each occurrence is reported once, which makes it possible to log or count them, and the event to look for is `agent.thread_context_compacted`.